A coding bootcamp's grader runs each student's test suite on its own Go server when the agent asks, and now holds one sentence to hand back. Claude Managed Agents calls this a custom tool, meaning the client runs it and reports the outcome. The Anthropic Go SDK builds a text result from two fields:

```go
result := &anthropic.BetaManagedAgentsUserCustomToolResultEventParams{
    CustomToolUseID: "sevt_abc123",
    Content: []anthropic.BetaManagedAgentsUserCustomToolResultEventParamsContentUnion{{
        OfText: &anthropic.BetaManagedAgentsTextBlockParam{Text: "All 42 tests passed."},
    }},
}
```

`CustomToolUseID` carries the ID of the `agent.custom_tool_use` event being answered, which matches the sentence to the right request. `Content` is a slice of unions, and `OfText` holds the text block. The value becomes the `OfUserCustomToolResult` variant of an event passed to `client.Beta.Sessions.Events.Send`.

The call's `evaluated_permission` is checked first. A `deny` is not run and gets no result at all, and an `ask` is confirmed before the tests run.